**My `claude` command is fully up to date, so `requiredMinimumVersion` can't hurt Claude Desktop on the same machine, can it?**

It can. Claude Desktop doesn't rely on the `claude` command you updated. It runs its own copy of Claude Code, and that copy updates only when Claude Desktop does. The managed setting `requiredMinimumVersion` blocks Claude Code versions older than the value you give it, such as `"2.1.336"`. For as long as Claude Desktop's copy is older than that minimum, none of Claude Desktop's sessions start. For that reason, don't set `requiredMinimumVersion` on a computer that also runs Claude Desktop on your organization's provider.